The head of a research team wants the earnings run finished before her analysts arrive in the morning. Nobody will be in the office overnight, and she asks what has to be switched on and by whom.

The answer in Anthropic's guide "The AI investment firm" is cloud sessions. On Claude Enterprise plans, an owner turns on cloud sessions for the teams that need them. With cloud sessions on, scheduled tasks can run overnight with no one at a desk. Because the step belongs to an owner and applies by team, the research head asks an owner on the firm's Enterprise plan to turn on cloud sessions for her team. Claude, which can run tasks on a schedule, can then carry out the overnight earnings run.